An Anthropic service account is what an Idira Secure Workload Access (SWA) workload acts as when it calls the Claude API through Workload Identity Federation. Give each service account one federation rule, the resource that matches a workload's SPIFFE ID and targets the account. A workload that needs different access gets a new rule and a new service account of its own. This pairing helps keep every rule narrow and limits which workloads get access.